`discover_zapier_actions` is the Zapier MCP server tool that searches Zapier's app catalog, taking `app` as a free-text query. Its result supplies the `selected_api` value that `enable_zapier_action` uses to enable an action for that app. A third tool, `disable_zapier_action`, removes an action and serves as the trim step after every enable. These roles are described in `use-zapier.md`, the Zapier reference of the build-connector skill in Anthropic's Small Business plugin.